Jotform Sign's page in the Claude marketplace says the plugin creates e-sign documents "for all use cases" and gives eight examples. They are employment contracts and onboarding documents; client agreements and service contracts; NDAs and confidentiality agreements; consent and waiver forms; sales proposals and approval workflows; vendor and partnership agreements; rental and lease agreements; and internal approvals, policies, and acknowledgments.